**The `ScreenShare` React component: event listeners**

`ScreenShare` is a React component in the Video SDK for Web screen-share guide of the partner-built Zoom plugin (anthropics/knowledge-work-plugins). Inside `useEffect` it registers handlers for `active-share-change` and `passively-stop-share` with `client.on`, and its cleanup function removes both with `client.off`. When the state is `'Active'`, the share handler calls `stream.attachShareView` with the sharer's `userId` and appends the returned element to a ref container. For any other state it calls `stream.detachShareView` and clears the container.

```typescript
const handleShareChange = async (payload: { state: string; userId: number }) => {
  if (payload.state === 'Active') {
    setActiveShareUserId(payload.userId);

    if (containerRef.current) {
      const element = await stream.attachShareView(payload.userId);
      containerRef.current.innerHTML = '';
      containerRef.current.appendChild(element);
    }
  } else {
    if (activeShareUserId) {
      await stream.detachShareView(activeShareUserId);
    }
    setActiveShareUserId(null);
    if (containerRef.current) {
      containerRef.current.innerHTML = '';
    }
  }
};

client.on('active-share-change', handleShareChange);
client.on('passively-stop-share', handlePassiveStop);

return () => {
  client.off('active-share-change', handleShareChange);
  client.off('passively-stop-share', handlePassiveStop);
};
```